**New hire here. My ticket just says "enable risk detection alerts" on our self-hosted Claude Managed Agents servers. Should flipping on risk detection be step one?**

It's the last step. Work through four stages in sequence:

1. Upgrade every server to a self-hosted Claude Managed Agents release that includes risk detection.
2. Set up email on the server: add your SMTP server to the settings file, set the password if the SMTP server needs a sign-in, and restart. You do this once.
3. Send a test email to each recipient with the `cma-server check-mail` command.
4. Turn on risk detection for your agents.

Risk detection emails you when a daily check finds new high-risk sessions and when it pauses an agent, which is why the mail setup comes before it.